**I raised the SDK's retry count, but failures halfway through a Claude API stream still aren't retried. Bug?**

That's expected behavior. A streaming response uses server-sent events (SSE), and the Claude API can hit an error after it has already returned a 200 status. Such a failure reaches you as an error event within the stream, outside the standard HTTP error mechanisms.

The SDK doesn't retry an error that occurs in a stream, so a higher retry setting, such as `max_retries` (`maxRetries` in TypeScript and PHP), doesn't change the outcome. Your own code has to catch the error while it reads the stream and then decide what to do, such as sending the request again.